`pre_compaction_tokens` is a field of the `agent.thread_context_compacted` event in Claude Managed Agents. Compaction here means that the conversation history was summarized so that it fits in context, and the event is the platform's notice that this took place. The field lets a developer gauge how much history was squeezed into the summary when reviewing a session's events.